Bill Pieroni of DXC Technology uses autonomy as his yardstick for where AI in insurance is heading. "Right now in the insurance industry, about 1% of decisions are autonomous," he said in Anthropic's customer story about DXC's use of Claude. "I'm talking no one touches, no one thinks about it. My vision is that it goes to 50%." The story notes that this would be a fifty-fold jump in a business making millions of judgment calls per carrier.